**Decision Guide: From Formative Check to Next Steps in a `k12-lesson-differentiation` Science Plan**

The science teacher plan in Anthropic's `k12-lesson-differentiation` skill builds in decision points for the teacher, from the middle of the lesson through what follows it.

**During the investigation or sense-making phase:** use the mid-lesson checkpoint. This required element must name a trigger or artifact. The skill's example has the teacher scan three notebooks once the observation table is complete. "Circulate and observe" does not pass.

**If a student finishes early:** deploy the Anchor Activity. It is the same student task printed on every worksheet, with one teacher-only line on when to use it, and it must require the foregrounded science and engineering practice (SEP).

**At the end of the lesson:** sort the exit ticket, the second required element. Its criteria must state what a student produces or demonstrates for this lesson's Performance Expectation (PE), and generic bucket labels without lesson-specific criteria fail. The Next Steps block then routes each result:

| Result | What Next Steps provides |
|---|---|
| Got it | A connection to the forward standard or upcoming lesson |
| Almost there | A targeted small-group or conferring move for a specific gap |
| Needs re-teaching | A specific reteach strategy, or a Tier 2/3 flag if the gap is persistent |

**After the check:** reconsider the groups. The Tier Grouping block gives each tier's placement signal in a bullet of at most 15 words and states its evidence in one sentence, either a prior CER (claim, evidence, reasoning) exit ticket or "Default profile applied — no FA data available" (FA is formative assessment). It marks the assignments as revisable, to be revisited after the formative check.

Between the Anchor Activity and Next Steps sit "Why this works (1)" and "Why this works (2)", each giving one specific tier design choice and its reasoning.